A `SystemMessageParam` carries a system instruction inside the `Messages` list of a Claude API request made with Anthropic's C# SDK. Its position is constrained: the entry before it must be a user message, and it either ends the list or has an assistant turn after it. Adding one calls for no edit to the request's top-level `System` parameter, which keeps its earlier value.

```csharp
List<MessageParam> messages =
[
    new UserMessageParam { Content = "Summarize the release plan." },
    new SystemMessageParam { Content = "Use bullet points from here on." },
];
```